A developer building on `claude-haiku-5-5`, `claude-sonnet-5-5`, `claude-sonnet-5-6`, `claude-opus-5`, `claude-opus-5-5`, `claude-opus-5-6`, `claude-mythos-5`, `claude-fable-5`, `claude-mythos-5-1`, `claude-fable-5-1`, `claude-mythos-5-2` or `claude-fable-5-2` can detect a declined request in application code and send it to a second model. The decline shows up as `stop_reason: "refusal"` on the Claude API response. These twelve are the supported models for the technique of retrying a refused request on another model.